Before a rollout, Samir, who runs developer experience, wants to learn two things: whether engineers keep coming back to the new coding tool, and whether they like working with it. He is unsure where each answer comes from.

Anthropic's prove lever for Claude Code on Google Cloud, the step that maps usage to ROI, draws them from different places. Adoption and usage metrics, such as activated users and their weekly and daily usage, are all derived from Claude Code's OpenTelemetry (OTel) data. They reveal depth of use, retention over time, and who the power users are. Satisfaction metrics cover happiness with Claude Code, perceived time savings, confidence in output, and friction. These come from a short survey run before and after rollout, followed by ongoing user check-ins, so Samir should send the first survey before launch.